Warp, which has Anthropic's claude-api skill built in, said that developers shouldn't have to leave Warp to look up Claude API parameters or caching rules. According to the company, with the Claude API skill built in, that knowledge is already there, so engineers stay in flow and ship faster. The statement accompanied Anthropic's announcement that Warp was bundling the skill.